Mei is building an internal dashboard for a publishing company, and she wants each throughput cap on a Claude workspace labeled by what kind of limiter it is. She needs to know which labels her code might meet.

In the Claude API's workspace rate limits, that label is `WorkspaceRateLimitType`, the rate limiter type. The reference declares it this way:

```
WorkspaceRateLimitType = "fast_itpmca" or "fast_otpm" or "input_tokens_per_minute" or 6 more
```

Its values include `fast_itpmca`, `fast_otpm`, `input_tokens_per_minute` and `input_tokens_per_minute_cache_aware`, among others, so those four names are not the complete set. The last two deserve distinct labels on Mei's dashboard: `input_tokens_per_minute` counts every input token, cache reads included, while `input_tokens_per_minute_cache_aware` leaves cache reads out.